**Video agent on Claude. How to confirm the visuals look right?**

Extract screenshots from the video and let Claude look at them. A video creation agent's system prompt can instruct Claude to use FFmpeg to pull screenshots from the video at regular intervals, for example:

```
Use FFmpeg to extract screenshots from the video at regular intervals to confirm visual quality
```

Those still images, taken at points throughout the video, are what Claude uses to confirm visual quality. The technique is a form of environment inspection, the practice of letting Claude observe its environment so that it understands the results of its actions. Verifying dialog placement is a separate check, which can use timestamped caption files generated by whisper.cpp.